For forecasting with PocketSmith data, Claude has the tools `cash_flow_forecast` and `forecast_accuracy`; for analysing spending and budgets it has `financial_health_snapshot`, `find_recurring_expenses`, `get_budget` and `get_budget_summary`. Alongside these are `get_account`, `get_attachment` and `get_category`. All nine names appear among the tools, or individual operations, listed in the Claude marketplace for the PocketSmith Complete Access connector.